**Why the old model name appears right after a switch in Slack**

Seeing the earlier model's name under Claude's answer to a switch request does not mean the request failed. That answer is written before the change applies, so the next reply's footer is the one to check for the new model. A failure is reported in words: if the session is unable to use the model requested, Claude states it in the same answer. This is how Claude Tag (Team and Enterprise plans) acknowledges a model switch in a Slack thread.